Running a one-person personal injury practice, a lawyer tracks filing deadlines, manages contingency cases and writes her own briefs. She has no general counsel (GC) or board, and she does not want a setup file full of blank corporate sections.

For the `solo` role, the cold-start-interview skill of the litigation-legal plugin (GitHub repository anthropics/claude-for-legal) has Claude write the solo structure: caseload, fee structure, client expectations, statute-of-limitations (SOL) tracking, retainer or contingency, and office management. It adds the firm-associate sections on case theory and the seed brief (a prior brief in house style), since solos write briefs and prepare depositions as associates do.

The in-house reserve, ASC 450, board-memo and settlement-authority-ladder-to-GC sections are omitted entirely. The skill calls them the wrong frame for a solo practice and says that including them as placeholders "adds noise rather than structure."